A team planning its misuse-review process for Claude on Amazon Bedrock needs to know where flagged transcripts will be listed. With Enterprise Frontier Safeguards (EFS) on Bedrock, the place to look is the bucket, under `review-cases/`. Missing what lands there has a cost: if Cases go unanswered and Anthropic can't reach the platform, the end customer might lose access to the models that EFS covers. Delivery differs from Claude Platform, since Safety Cases on Bedrock come only as files.